**Q: What are my options for getting scheduled posts out of the social-content-engine skill in Anthropic's Small Business plugin? I'm on a cheaper HubSpot plan.**

The social-content-engine skill has two staging paths, ranked by preference. First is HubSpot social staging, which needs HubSpot Marketing Hub Professional or higher and leaves a scheduled post in the HubSpot campaign queue. Second is a scheduling CSV, a file you import into Buffer, Later or whichever scheduling tool you use. The skill turns to the CSV when the owner has no HubSpot at all or has a non-Professional HubSpot plan. If your plan is below Marketing Hub Professional, the CSV is your path. On either one, the post is staged rather than published.